Only the "deep review" button of a patent-drafting tool broke when the model changed from Claude Opus 4.8 to Claude Opus 5 (`claude-opus-5`). It returns a 400 error, while the quick-edit button works. Both buttons send the same line to turn thinking off:

```json
"thinking": {"type": "disabled"}
```

The difference is effort, the level setting that steers Claude Opus 5. Quick edits run at `medium`, and deep review runs at `xhigh`. At its launch on July 24, 2026, Claude Opus 5 brought a breaking change from Claude Opus 4.8: disabled thinking combined with effort `xhigh` or `max` returned a 400 error. Claude Opus 5 has thinking on by default and allows disabling it only at `low`, `medium` or `high`.

The developer has two fixes: remove the `thinking` line from deep review and keep `xhigh`, or keep the line and lower effort to `high`.